`clips:read:list_user_clips` is the granular OAuth scope for the Zoom Clips endpoint "List all clips". The Zoom plugin's reference `granular-scopes.md`, in Anthropic's knowledge-work-plugins repository, lists it in three forms:

```
clips:read:list_user_clips
clips:read:list_user_clips:admin
clips:read:list_user_clips:master
```

No other Zoom Clips endpoint in that reference is shown with a scope ending in `:master`, so listing all clips stands alone in having that third form.